Going through a list of possible outbound destinations, site reliability engineer Karim spots `http-intake.logs.us5.datadoghq.com` and wonders whether he must open it before launch. He is preparing a Claude Code self-hosted environment, the public beta on Team and Enterprise plans in which cloud sessions run on runners deployed inside his network.

That host receives Anthropic operational metrics on port 443. These are off by default in self-hosted environments, so a default deployment doesn't need the rule. The host is required only when this environment variable is set:

```
CLAUDE_CODE_BYOC_ENABLE_DATADOG=1
```

If Karim sets it, he allows `http-intake.logs.us5.datadoghq.com` on 443. Otherwise he leaves the host off the list. It is separate from `browser-intake-us5-datadoghq.com`, which receives Anthropic error-report uploads under different conditions.